It is Tuesday evening, and Hannah, who runs a community food bank, has a board meeting on Thursday. She knows what she wants to tell the board about volunteer numbers and winter plans, but PowerPoint shows her only an empty title slide. Starting from nothing is the part that always takes her longest.

Claude for PowerPoint (also called Claude in PowerPoint) can create a new deck from a prompt, meaning a written description of what the person needs. Hannah can write something like, "Create a deck for our board meeting that covers volunteer recruitment and our plans for the winter season." Claude then generates the slides, and she never has to leave PowerPoint. Because Claude for PowerPoint also edits slide content, she can revise the deck with Claude afterward.